Diego is writing a one-page cheat sheet for a new hire at his agency, and he wants the exact names of what the newcomer can type after adding the SearchAtlas Toolkit plugin from the Claude marketplace.

The plugin's marketplace page lists six commands:

```
/build-website
/business-report
/help
/launch-website
/my-account
/onboard-client
```

Each has its own job. `/build-website` generates a new marketing website from brand vault data, while `/launch-website` plans a new-site launch. `/business-report` is a deep dive into one business, `/my-account` gives an overview of the SearchAtlas account, and `/onboard-client` is a guided wizard for bringing in a new client. Diego can put `/help` at the top of the sheet, since it is the command reference that lists all `/searchatlas:*` commands.